Five dimensions, numbered in a set order, organize a design review in Anthropic's Design plugin. The review opens with First Impression, labelled "2 seconds", continues to Usability, then Visual Hierarchy, then Consistency, and ends with Accessibility. This sequence is the Critique Framework of the design-critique skill, which can be found in the GitHub repository anthropics/knowledge-work-plugins.